**Q: Defining a Claude tool in Go: is `Description` a normal string like `Name`? And what's `OfTool`?**

The two fields differ. On `anthropic.ToolParam` in the Anthropic Go SDK, `Name` takes a plain string, while `Description` is set with `anthropic.String("...")`. The third piece, `InputSchema`, is an `anthropic.ToolInputSchemaParam` with `Properties` and `Required`.

`OfTool` is the field of `anthropic.ToolUnionParam` that holds a pointer to your tool. The `Tools` field of a request expects these wrappers:

```go
toolParams := []anthropic.ToolParam{
	{
		Name:        "get_coordinates",
		Description: anthropic.String("Returns the latitude and longitude of a place."),
		InputSchema: GetCoordinatesInputSchema, // an anthropic.ToolInputSchemaParam
	},
}
tools := make([]anthropic.ToolUnionParam, len(toolParams))
for i, toolParam := range toolParams {
	tools[i] = anthropic.ToolUnionParam{OfTool: &toolParam}
}
```

Assign the result with `Tools: tools` in `anthropic.MessageNewParams`.